A video-captioning service notices its disk shrinking as old jobs leave working files behind. The developer's plan is to prune Docker volumes every night.

In self-hosted Claude Managed Agents on Docker Compose, pruning can delete the files of live sessions. While the disk is low but not yet full, use the `cma-clean-workspaces` command:

1. Copy needed files from sessions that are finished or past the idle limit.
2. Archive the finished sessions from the API client.
3. If the stack has a custom project name, export it as `COMPOSE_PROJECT_NAME`.
4. Run this from the directory that holds `docker-compose.yml`:

```bash
docker compose exec sandbox cma-clean-workspaces now
```

The command removes the volumes of sessions that are archived or past the idle limit, and their files are deleted permanently. A disk that is already full needs a separate recovery procedure.